**Nervous first-timer here. Could Claude hit our production system to capture baseline outputs while running `modernize-transform`?**

Not without your explicit approval. The `modernize-transform` command in Anthropic's Code Modernization plugin tells Claude to record baselines, the old system's outputs used for comparison, from the legacy code running on the local machine or against a test environment that you named. It is told never to call a production or third-party service, register an account, or send or change real data to record a baseline unless you approved that exact target in the plan. In that case the plan must say which calls will be made and which of them write.